The `algorithm` field of each entry in `log_keys`, returned by `GET /v1/compliance/transparency_log/keys`, names the key type, such as `ecdsa_p256_sha256` or `ml_dsa_65`. A verifier that you maintain yourself for the Access Transparency log (beta) has to read this field first and skip any key it does not support before parsing `verifier_key`. Make that change before February 5, 2027. On that date the ML-DSA-65 key starts signing, and `log_keys` lists it once it does.